**What is my Lambda function's tool called once it's behind the gateway?**

After an AWS Lambda function or an MCP server of your own is placed behind an AgentCore Gateway, its tools get prefixed names. The thing placed there is called a target, and for Claude Managed Agents on Amazon Bedrock, in beta, the gateway joins the target's name and the tool's name with three underscores. So `search_tickets`, served by the `tickets` target, appears as `tickets___search_tickets`, following the pattern `<target>___<tool>`.